Someone typed their router's admin password into a home-network troubleshooting chat running on `claude-sonnet-5-6`, and the developer scrubbed it from the saved messages. The next Claude API call returned a 400: "The block is bound to a different conversation". The edit changed content that came before Claude's thinking blocks, so those blocks now fail the prefix check.

The usual quick fix, `thinking.block_binding.prefix_mismatch_behavior: "drop_block"` with the beta header `thinking-binding-controls-2026-08-01`, is the wrong tool here, because the thinking would remain in the app's stored history. After removing a secret, personal data, or injected text, delete the thinking yourself. Remove the block the error names and each `thinking` and `redacted_thinking` block after it. Remove all of them if the history contains `role: "system"` messages or consecutive messages with the same role. Leave the other blocks in place, resend, and never restore what was removed.